The owner of a sheet-music library approves every new integration and has one question for her engineer: under which terms would the library let choir directors register with their Claude accounts while adding its connector?

The feature in question is sign-up from a connector, which is part of signing in with Claude. Anthropic provides signing in with Claude as a Beta Service, that is, prerelease software. It is provided under the developer's agreement with Anthropic, such as the Commercial Terms of Service (https://www.anthropic.com/legal/commercial-terms), and under the Service Specific Terms (https://www.anthropic.com/legal/service-specific-terms). The engineer sends the owner the library's agreement together with the Service Specific Terms.

He adds the warning that comes with the beta status: endpoints, parameters and behavior can change, and the service might not be suitable for production use.